The moment an organization replaces its Inference hooks request signing secret, the earlier secret becomes invalid. Both a replacement and a first-time creation leave an entry in the Claude Compliance API activity feed at `GET /v1/compliance/activities`, and a boolean named `rotated` separates them: `false` marks the organization's first secret, `true` marks one that took the place of another. The entry's type is `inference_hooks_signing_secret_generated`, returned as an `InferenceHooksSigningSecretGenerated` object.